**Q: PDF citations from Claude: how do I know which pages to open?**

Read the two page fields on the citation. When you send a PDF to the Claude API with the citations feature enabled, Claude returns references that tie its claims to parts of the document. In each one, `start_page_number` marks where the cited text begins and `end_page_number` marks where the cited text ends.

Together they locate the supporting passage within the PDF, so your application can tell users where to look in the original. The passage itself is in the `cited_text` field of the same citation. These page fields are for PDF documents, and plain text sources return character positions instead.